Getting contextualized chunks into Elasticsearch takes three steps in the Claude Cookbook's contextual retrieval guide of September 13, 2024. First, every chunk becomes a Python dict with an `_index` key and a `_source` key. Inside `_source`, four values keep their names (`contextualized_content`, `doc_id`, `chunk_id`, `original_index`), while `original_content` is stored as `content`. Second, the list is loaded in one helper call, and third, the index is refreshed:

```python
success, _ = bulk(self.es_client, actions)
self.es_client.indices.refresh(index=self.index_name)
return success
```

The method that performs these steps is `index_documents` on the `ElasticsearchBM25` class.